Browser use is a client tool on Claude Platform: the developer's application drives a real browser and hands page text or screenshots back to Claude as tool results. Consider it in place of the web fetch tool when a page needs JavaScript rendering, clicking or form filling. The two differ in who does the work. Web fetch is a server tool run by the Claude API, and it currently does not support websites dynamically rendered with JavaScript.